The README of Agent Battle, Anthropic's Minecraft workshop on Claude Managed Agents, points to two behaviours that it calls real lessons about agent composition. First, attaching the wiki MCP without a nudge in the prompt gives the agent a `lookup()` tool that it never calls. Second, a prompt written from scratch that ignores the start_kit inventory, the items the bot begins with, can send the agent off crafting things it already has.